# Pre-launch checklist: harness tools for a Claude Fable 5.1 agent that delegates and inspects media

This checklist is for a coding agent in which Claude Fable 5.1 acts as lead, handing subtasks to subagents (helper agents), and also examines complex visual material such as dense charts or videos. The harness is the surrounding code that runs tools and builds each request.

## Delegation

- [ ] **The lead is not held up by each subagent.** Confirm that nothing in the harness makes Claude Fable 5.1 stop and wait every time it delegates.
- [ ] **Results have a return path.** When a subagent completes, its output goes to the lead in a later `user` message. Test this by launching a slow subagent and confirming that its result appears in the conversation once it is ready.

## Visual inputs

- [ ] **The raw media is reachable.** For the full vision benefit on complex inputs, Claude Fable 5.1 runs as an agent with access to a container, and the raw images or videos are stored in that container.
- [ ] **Image libraries are installed.** The container includes basic image-processing libraries; PIL and OpenCV are examples.
- [ ] **A fallback exists if there is no container.** Where operating a container is more overhead than the project can carry, supply at least an image-cropping tool. It helps by itself, although the agent-with-container arrangement is the one that yields the full benefit.
- [ ] **The crop tool starts from a known-good definition.** Anthropic's crop tool recipe in the Claude cookbook, at https://platform.claude.com/cookbook/multimodal-crop-tool, provides a working one.